**Q: Google Cloud shop here. Is Claude Sonnet 4.5 still an option for us, or only the older Sonnet 4?**

Of the two, only Claude Sonnet 4 remains on Google Cloud. It is retired everywhere except Claude Models on Google Cloud (Google managed). Claude Sonnet 4.5 is retired as well, and its one exception is Amazon Bedrock, specifically the `bedrock-runtime` endpoint. Each model survives on a different cloud.

Their limits and base prices are identical. Both have a context window of 200K tokens and a max output of 64K tokens, and both cost $3 per million input tokens and $15 per million output tokens. The latest Sonnet, Claude Sonnet 5.6, has a 1M-token window and 128K max output for $2 input and $10 output per million tokens.